The "Course quiz" is the only quiz in "Introduction to evals" on Claude Academy, where it is labeled "Quiz 1 of 1". Its listed length is 10 minutes. The quiz belongs to the "Quiz and next steps" part of the course, comes after the lesson "Evals in production: CI, batch, and drift", and is followed by the completion badge.